A fashion brand manager adds a menswear label to her competitor library. The command reports success, yet not a single ad came with it, and she is unsure what that means. She ran `quickdesign spy add` from the QuickDesign CLI (`@quickdesign/cli`), which registers brands in the Spy Brands library, and got `ad_count: 0`.

That result has two possible causes. The first is that the brand has no active Meta ads. The QuickDesign skill says this is common for premium or editorial brands like Aimé Leon Dore, and then the brand row is fine and there is nothing to scrape.

The second is that the initial scrape silently failed or timed out. The backend's `fetchEnrichAndSaveBrandAds()` call, which runs inside the add, can return empty even when ads exist, most often because of a 504 on the Playwright fallback path.